A bike-repair troubleshooting kiosk crashes partway through some replies. Its Python loop reads `delta.text` from every `content_block_delta` event in the Claude API stream, and that assumption stopped holding once the developer requested a summary of Claude's thinking (its reasoning before the answer) with `thinking={"type": "adaptive", "display": "summarized"}` on `claude-opus-5-6`.

Two kinds of delta now share the same event type. Summary text comes as `thinking_delta` and is read from `delta.thinking`. Answer text comes as `text_delta` and is read from `delta.text`. The event type alone cannot tell them apart, so the loop checks `event.delta.type`:

```python
for event in stream:  # stream from client.messages.stream(...)
    if event.type == "content_block_delta":
        delta = event.delta
        if delta.type == "thinking_delta":
            print(delta.thinking, end="", flush=True)
        elif delta.type == "text_delta":
            print(delta.text, end="", flush=True)
```

From those two branches, the kiosk can send the diagnosis reasoning and the repair steps to different parts of the screen.